**Briefing: the Claude Code cost and ROI webinar for Google Cloud**

"How to control costs and show ROI for Claude Code on Google Cloud" is a technical webinar available on demand on claude.com. ROI stands for return on investment. The webinar is intended for teams that run Claude Code at scale, and it starts from two questions that such teams eventually get: "What is this costing us, and are the results worth the investment?" Its stated aim is to show how to answer both.

**Format.** The event is pre-recorded. It rebroadcasts a session that was originally held on 1 September.

**Speakers.** Two people present. Roy Arsan works in Applied AI at Anthropic, and Ivan Nardini is a Developer Relations Engineer (AI/ML) at Google Cloud.

**Structure.** The webinar moves through two stages. In the first, the presenters configure the Claude apps gateway on Google Cloud to govern spend and access. In the second, they take the data that the gateway produces and show how to turn it into a business case that, in the words of the webinar's description, "holds up under scrutiny."

**How return is shown.** For the question of whether the results justify the spend, the webinar teaches teams to connect usage data to productivity signals. The signals it gives as examples are commits, pull requests and cost per commit. Linking usage to these signals is how it demonstrates the return on a Claude Code on Google Cloud investment.